Before moving his university department's document-processing agent into daily use, Marek has three practical questions: how much the department can store, whether old uploads will pile up, and whether busy weeks will run into request limits.

Anthropic's general availability announcement for the Files API speaks to each. The Files API is the Claude Platform's storage for the documents an agent reads and writes, where a file is uploaded once and referenced by ID in later requests. With general availability it gained automatic file expiration, 5x higher rate limits, and 1 TB of storage per organization. Marek should note that the 1 TB figure is stated per organization, so that is the unit to plan around. The release came alongside general availability for computer use and the Skills API.